To stop a spreadsheet from executing imported text as a formula, a single quote is placed in front of it: `'=SUM(A1:A10)` appears as the text `=SUM(A1:A10)` and does not run. Any cell whose text came from a document, a tool result or a user paste needs this treatment, while self-written headers and computed values do not. CSV files need RFC 4180 quoting as well, for embedded commas, double quotes and newlines. Anthropic's corporate-legal plugin prescribes these steps to Claude in its integration-management skill.